A deal desk analyst at an advertising agency is being pressed to get a client's confidentiality agreement signed today, but screening gave it the worst rating. She needs to tell the account team what happens next.

In `triage-nda`, the skill in Anthropic's legal plugin that has Claude pre-screen an NDA (non-disclosure agreement), the worst rating is RED, for significant issues such as an embedded non-compete or a hidden IP assignment. The routing begins: "Full legal review required. Do not sign." Three paths follow. The NDA can be negotiated, answered with a counterproposal using the organization's standard form NDA, or rejected.

If the agency has a standard form NDA, the skill tells Claude to recommend sending it as the counterproposal. The typical timeline listed for RED is 3-5 business days, so a same-day signature is not the expected outcome.